**Q: What does the cookbook-audit skill expect from the setup part of a notebook?**

Under Prerequisites & Setup, the checklist in the cookbook-audit skill from anthropics/claude-cookbooks first looks at what the reader is told. The notebook should clearly list the required knowledge and the required tools, such as the Python version and API keys, and mention recommended background if applicable.

It then looks at the setup code, with four expectations:

- `%%capture` is used on pip install cells to suppress their output.
- `dotenv.load_dotenv()` is used, not `os.environ`.
- A `MODEL` constant is defined at the top.
- Related installs are grouped in a single command.

The checklist refers to Section 2 of `style_guide.md` for this part of a notebook.